**`session.error` event (Managed Agents, Amazon Bedrock, beta)**

`session.error` reports a problem that occurred during session execution. Its `error` field takes one of 14 variants, among them:

- `BetaManagedAgentsModelOverloadedErrorObject`: the model is overloaded, emitted after automatic retries are exhausted.
- `BetaManagedAgentsModelRateLimitedErrorObject`: the model request was rate-limited.
- `BetaManagedAgentsModelRequestFailedErrorObject`: a model request failed for a reason other than overload or rate-limiting.
- `BetaManagedAgentsMCPConnectionFailedErrorObject`: connecting to an MCP (Model Context Protocol) server failed.
- `BetaManagedAgentsMCPAuthenticationFailedErrorObject`: authenticating to an MCP server failed.
- `BetaManagedAgentsToolUseLimitReachedErrorObject`: a limit on tool use was reached.